Checking a delivery note against its order is one of five sample tasks proposed for a Claude marketplace plugin. The others have Claude report which supplier invoices fall due this month, locate a lease agreement and give the last day for notice, start the company's approval workflow for new invoices, and redact personal data in HR files before the user shares them. The suggestions come from PaperOffice, which offers them as prompts for its document management plugin.